An Admin API key with just `read:plugins` gets a 404 if it tries to download a plugin archive from an organization other than its own. The same holds for every key except a `read:org_audit` or `read:compliance_org_data` key created for all linked organizations of a parent. Conversely, keys without an organization of their own can never omit the target organization. In Anthropic's Plugins API (Claude Enterprise only), these rules govern the `organization_id` query parameter of Download Plugin Version Archive.